Stitching stream events back into a whole message is work that the beta Anthropic Rust SDK can do for a Claude API caller. The finished message, with fields such as `message.usage.output_tokens`, comes from `stream.final_message().await?`, whether the program printed the events in a `try_next()` loop or skipped the loop. What turns this on is `accumulate()`, written ahead of `.await`.

```rust
let mut stream = client.messages().create_stream(params).accumulate().await?;
while let Some(event) = stream.try_next().await? {
    if let Some(text) = event.text_delta() {
        print!("{text}");
    }
}
let message = stream.final_message().await?;
```